**Q: I've used the Anthropic Terraform provider for a while but never dug into the agent toolset. Where do the default tool settings show up when I list agents?**

They show up in `default_config`. Within the `anthropic_beta_agents` data source, `items.tools.agent_toolset_20260401` has two read-only attributes. One is `default_config`, of type Attributes, which the schema describes as "Resolved default configuration for agent tools." The other is `configs`, an Attributes List whose entries have a nested attribute per tool, such as `bash`, `edit` or `web_fetch`. The full path to the defaults is therefore `items.tools.agent_toolset_20260401.default_config`, and the per-tool list is at `items.tools.agent_toolset_20260401.configs`. The provider is in public beta, so breaking changes that require configuration updates are possible.